A septic contractor walks Claude through last Tuesday's permit paperwork for one customer and asks for a routine he can reuse. His worry is that the result will only ever work for that customer, that date and that fee.

Anthropic's Small Business plugin addresses this in its build-agent skill, which writes a reusable skill from a task the owner keeps doing by hand. One of its rules for Claude is not to hardcode the example: "Names, dates, and amounts vary; the sequence does not." Claude is told to sort each part of the task into what is fixed, such as the sequence, sources, output format and rules, and what varies, such as dates, names, amounts, which file and which customer. The permit steps go into the new skill, while that customer's name and fee stay variable, so the skill works on next week's job too.